"We have no async code, so this part won't touch us," says the maintainer of a crossword-clue generator while moving it to 1.x of the `anthropic` Python SDK. The generator uses the sync client and saves Claude's unparsed HTTP body next to each puzzle.

It gets that body through `.with_raw_response`, which on a sync client now returns `APIResponse` in place of the 0.x `LegacyAPIResponse`. `r.parse()` behaves as before, but two former attributes are now methods, so sync code breaks too:

```python
r = client.messages.with_raw_response.create(...)

# 0.x
body_text = r.text
body_bytes = r.content

# 1.x
body_text = r.text()
body_bytes = r.read()

message = r.parse()  # same in both versions
```

The second edit also changes the name: `r.content` turns into `r.read()`. No `await` is needed on the sync client.